**New to the Cafeteria connector in Claude. If I pick a topic, can it tell me which names come up most, and can I narrow it to, say, one state?**

It can do both. For a topic you choose, the Cafeteria connector for Claude finds what young consumers mention most and returns a ranked list, which can cover brands, products, people, shows and songs. Each item comes with two numbers: a mention count and a count of unique respondents. You can filter the ranking by age, by gender and by US state, so narrowing to a single state is supported. What you get back depends on the data available to your organization and on the filters you apply.